**Q: I want to tweak the sentry-autofix agent's prompt, but I'm dreading it because re-running setup will wipe my Sentry login. Any way around that?**

No workaround is needed, because a re-run keeps the Sentry credential the vault already has. To change the model, prompt, or tools of the agent in the sentry-autofix quickstart (Claude Managed Agents, anthropics/claude-quickstarts), edit `agents/issue-fixer/agent.yaml` and run the setup script again:

```bash
./agents/setup.sh
```

The script's `ant apply` step updates what changed and records the resource IDs in `claude-lock.json`. The app reads that lockfile to find them.